Sampling, elicitation and roots are the three MCP features that the `build-mcp-server` skill's server-capabilities reference says to use only after checking the client's capabilities. The client must support `sampling: {}`, `elicitation: {}` and `roots: {}` respectively. A TypeScript server checks with `server.getClientCapabilities()`, and a Python fastmcp server reads `ctx.session.client_params.capabilities`. Where the client doesn't support elicitation, the fallback is to return text and ask Claude to relay it.